`ant apply .` handles later changes to the webhook demo's agent in anthropics/claude-quickstarts as well as its first creation. After editing the agent's file, `agents/webhook-demo.md`, you run the command again from `webhook-demo/`:

```sh
ant apply .
```

The rerun publishes a new version of the same agent. It can do so because the lockfile `claude-lock.json` remembers which resources the directory's files became.